An operations analyst at a trucking firm has a Python script in which Claude asks for the current time. After running her function, she pastes the answer into an ordinary chat line such as "The function said 12:47:13" and sends that.

The Claude API has a dedicated structure for this, called a tool result block. It has `"type": "tool_result"`, it goes inside a message with the `user` role, and it tells Claude what happened when the tool was executed:

```python
messages.append({
    "role": "user",
    "content": [{
        "type": "tool_result",
        "tool_use_id": tool_use.id,
        "content": "12:47:13",
        "is_error": False
    }]
})
```

Here `tool_use` is the block in which Claude requested the call. Unlike her improvised sentence, the block carries the ID of that request, the output as a string, and a flag that says whether an error occurred.